An advisor looking for the list of research pieces behind a client meeting prep doc finds it in the Data Note, beneath the line labelled "Sources and as-of", with a single unaltered line for each piece. The `notes` that came back from the same research are absent, because they are meant for Claude and not for the document. These placements are set by the pre-meeting skill in Claude for Financial Advisors, Anthropic's plugin, where every research read returns two parts named Entries and Sources.